Priya has just joined a support-tooling team and needs to size a project: how many calls does Zoom offer for call routing logic, message boxes, history, agent notes and opening times? She wants a rough count before estimating.

The Zoom plugin in Anthropic's knowledge-work-plugins GitHub repository (`partner-built/zoom-plugin`) answers this with its Zoom Contact Center API reference, `skills/rest-api/references/contact-center.md`. That file groups operations by tag. Among its tags, Flows has 11 operations, Inboxes 18, Logs 5, Messaging 1, Notes 4 and Operating Hours 14. Each path in it sits under the base URL `https://api.zoom.us/v2`, so listing flows, for instance, means calling:

```
GET https://api.zoom.us/v2/contact_center/flows
```

The inventory mirrors Zoom's API Hub OpenAPI document, and Priya should check the exact scopes for each operation on its API Hub page before building.